**Q: We just installed Anthropic's Legal Productivity Plugin and have no response templates yet. My understanding is that `/legal-response` can help build one. True?**

That is true. Step 6 of the `/legal-response` skill, "Template Creation," applies when no template exists and the user wants to create a new one. In that case Claude is told to do three things: walk through the skill's Template Creation Guide, present the finished template for review, and suggest that you save the approved template to your local settings for future use. Saving is a suggestion made to you. Local settings, such as `legal.local.md` or a templates directory, are where the skill tells Claude to look for templates when it handles an inquiry.